**Q: We've tried a few ways of keeping our Claude agent's context under control, and honestly everyone has a favorite. What should we chart to compare them fairly?**

Follow the approach of the Claude Cookbook context engineering notebook (March 20, 2026). Plot context tokens per turn for each session, including cached tokens. Mark the turns where tool-result clearing (dropping old tool outputs) or compaction (summarizing the context) fired, and draw the configured trigger thresholds as horizontal reference lines. Then compare final context size and number of file reads across sessions.

The notebook totals context in Python from the API response's usage, because `input_tokens` alone excludes cached tokens and would show misleading dips:

```python
u = response.usage
total_in = (
    u.input_tokens
    + (getattr(u, "cache_read_input_tokens", None) or 0)
    + (getattr(u, "cache_creation_input_tokens", None) or 0)
)
```